**Q: My retry logic is a bit blunt, and the same inline tool definition may get sent to Claude twice. Do I need to deduplicate?**

You don't. With the `inline-tools-2026-09-15` beta header on the Claude Messages API, a `tool_addition` block in a `role: "system"` message can carry a full tool definition, wrapped as `tool_definition`. If an identical definition arrives a second time, nothing changes, which makes resending safe on a retry. Say you defined `db_query` earlier and your client sends the very same definition again: the tool stays as it was.

Make sure the copy really is identical. A different definition under the same name is treated as an update and replaces the earlier one from that position onward.